For a music festival's stage-scheduling agent, a developer drafts the shortest possible settings list for Amazon Bedrock and marks two open questions: must the AWS Region be written down, and will the server need an upgrade whenever a new Claude model appears?

A self-hosted Claude Managed Agents server with `inference.provider` set to `bedrock` treats `inference.region` as optional. Left unset, the server takes the Region that the AWS SDK's default chain finds. Set `inference.region` to choose the Region explicitly.

New models are handled by `inference.list_models` (`CMA_INFERENCE__LIST_MODELS`), a `bedrock`-only setting that defaults to `true`. It makes the server read Amazon Bedrock's lists of Claude models, and with those lists agents can use a model that came out after the server's own release. The developer can leave both settings off the list and rely on their default behavior.